**Checking attribution right after a deploy**

Traffic sent minutes ago may not be visible yet when you verify that end-customer IDs are reaching Anthropic. Allow for up to 24 hours, although 4 hours or less is typical. Widening the dates is a poor fix, since a lengthy span risks a timeout and pulls in requests that predate your rollout of IDs. Both limits belong to the usage report grouped by `user_profile_id`, part of the beta Usage and Cost Analytics API, which measures this on the Claude API and Anthropic-managed Claude Models on Google Cloud.